**Q: Experienced Java dev here. I'd like a `List` of GitHub repositories for a single Claude Managed Agents session. Do I drop the raw params objects straight into `List.of`?**

Wrap them first. In the Anthropic Java SDK (beta Managed Agents API), each `BetaManagedAgentsGitHubRepositoryResourceParams`, which describes one repository mounted as a session resource, goes through `SessionCreateParams.Resource.ofGitHubRepository(...)`. You then collect the wrapped values with `List.of(...)`:

```java
import java.util.List;

var resources = List.of(
    SessionCreateParams.Resource.ofGitHubRepository(BetaManagedAgentsGitHubRepositoryResourceParams.builder()
        .url("https://github.com/org/frontend")
        .mountPath("/workspace/frontend")
        .authorizationToken("ghp_your_github_token")
        .build()),
    SessionCreateParams.Resource.ofGitHubRepository(BetaManagedAgentsGitHubRepositoryResourceParams.builder()
        .url("https://github.com/org/backend")
        .mountPath("/workspace/backend")
        .authorizationToken("ghp_your_github_token")
        .build()));
```

Every entry keeps its own URL, mount path and GitHub token.